Whether a practice handles patent, trademark, copyright, trade secret or design work, and whether it is oriented toward prosecution, transactions, enforcement or an in-house portfolio, is recorded in one part of the ip-legal plugin's profile. Another part records a conservative, middle or aggressive setting, along with its meaning for clearance thresholds, FTO (freedom-to-operate) opinions and the escalation of cease-and-desist letters. These parts are called IP practice profile and Risk posture, and both appear in the map shown by the `/ip-legal:customize` skill in Anthropic's claude-for-legal GitHub repository.